A lawyer charting a breach of contract claim about goods can be offered two element lists: the common-law breach elements and the U.C.C. (Uniform Commercial Code) ones, namely conforming tender, acceptance / rejection / revocation, cure, cover and seller's remedies. Both appear when the matter sits in a U.C.C. Article 2 jurisdiction, and the user picks which to use. The instruction to present both comes from the civil mode of the `claim-chart` skill in Anthropic's claude-for-legal litigation-legal plugin, which counts every state but Louisiana as an Article 2 jurisdiction.